**Q: In the Zoom Video SDK for Windows, I assumed only `initialize` reports an error code and `cleanup` just returns `void`. Correct?**

No, both of them return `ZoomVideoSDKErrors`, the SDK's error-code type. The Zoom plugin's Windows API reference in anthropics/knowledge-work-plugins lists two lifecycle methods on `IZoomVideoSDK`, the main interface of the Video SDK:

```cpp
virtual ZoomVideoSDKErrors initialize(ZoomVideoSDKInitParams& params) = 0;
virtual ZoomVideoSDKErrors cleanup() = 0;
```

`initialize` takes a reference to a `ZoomVideoSDKInitParams` struct, which holds startup settings such as the required `domain` (`L"https://zoom.us"`) and the `enableLog` flag, and it is meant to be called once. `cleanup` takes no arguments, and its result can be checked in the same way as the result of `initialize`.